**Evidence that hides the very bug being hunted**

Converting Claude API responses into internal types and serializing them again can be lossy. For Claude Mythos 5.1 and other preserved-thinking models, that loss counts as editing an earlier turn, so later reasoning is dropped or the request errors. To observe it, you have to look at the request JSON in the form it was transmitted. Saving the application's own message objects to disk is the shortcut to avoid here, since that kind of recording masks the re-serialization; capture at the HTTP layer when you can.